Omar travels for sales work and often asks Claude where to eat after a late meeting. He wanted to know what Anthropic does with his whereabouts if he lets Claude see where he is.

Anthropic's Privacy Policy covers this under "Technical Information", a category that includes device location. The changes announced for September 28, 2025, with the effective date later moved to October 8, 2025, added Technical Information to Section 10 (Legal Bases for Processing). They stated that when a user chooses to share their location with Claude, Anthropic uses that information to help pull relevant information for the query. Restaurant recommendations for a particular city were the example given, which matches Omar's case. That described use is tied to his own choice to share the location.